**Aren't `stop_reason` and `status` redundant? I'd like to drop one from my eval rows.**

Keep both; a `results.jsonl` row in the `/claude-api build-eval` layout carries the two of them, together with `prompt_id`, the full `prompt` text, `tags` and `grade`. `status` has just two values: `ok`, or `truncated` when Claude's response ran into `max_tokens`.

The `truncated` status changes how the row is treated. The report counts truncated rows but leaves them out of the means, so an answer that was clipped partway isn't scored as a wrong answer. For example, in a 50-row run where 3 responses hit the limit, the averages cover 47 rows and the 3 are reported as truncated.